A quality director uploads a very long manual, several spreadsheets and one oddly named scan. She wants to know whether all of it gets read end to end, and what happens to the scan if nobody can tell what it is.

The `onboarding` skill in the Claude for Manufacturing plugin follows a rule titled "Classify first, deep-read second". The first pass reads only a header row or a first page, and uses it to decide what each file is and which onboarding step it routes to. Only a file that routes to a step is read in full, and only for what that step needs. As the skill puts it, "A quality manual is not read cover to cover to find a certificate date."

If her scan cannot be identified, it goes to the gaps list, where it is named and asked about in one line.